Long agent sessions produce more events than a person can read, which makes it hard to notice when an agent did more than it was granted. In Claude Managed Agents, a beta feature, one optional answer is to have Claude read the events once they have been written, in a job you operate separately from the sessions themselves. That job is called an offline reviewer. To build one, start from the Claude Cookbook's security review recipe, which has working code, a review prompt, and the setup steps: https://platform.claude.com/cookbook/managed-agents-cma-agent-security-review